Zero to six thinking tokens was all that a capital-city question took in one test at the default effort, against 90–163 for a two-option pricing problem. The gap arises because Claude considers the input's complexity and whether reasoning would improve its reply. Plain factual questions may produce no thinking block, and multistep problems produce long ones. Claude Platform calls this behavior adaptive thinking.